To find out which model the advisor tool called and how many tokens that call used, check your Claude API traces. As of December 16, 2026, API tracing, which sends OpenTelemetry spans to a destination you add, records every call from the advisor tool to its model as one span. Those spans are named `anthropic.model_request`.